A postmortem at a radio station needed two dates. The station's playlist-blurb writer, built on a Claude 1 model and then left alone, had stopped working in November 2024, and the author of the report wanted to show how much notice the team had missed.

Anthropic announced the deprecation of the Claude 1 models on September 4, 2024. That announcement was the first date for the report. The second was November 6, 2024, when Anthropic retired the Claude 1 and Instant models, about two months later.

The two events belong on separate lines: the September 4 entry was the deprecation announcement for Claude 1, and the November 6 entry was the retirement. Both appeared in the Claude Platform release notes, each pointing to the Model deprecations page for details.